**Q: I passed my credentials and MCP servers on one call to a message thread, then ran the tool loop, and the follow-up requests went out without them. Where are they supposed to go?**

Set them on the thread or the runner, not per call. With message threads (beta) in the Anthropic Python SDK, a tool runner sends tool results without an earlier call's arguments, so values given to a single call don't travel with those requests. The same placement applies if you might resume a stopped reply by hand. When you use `thread.tool_runner()`, two specifics matter: set the MCP servers on the thread itself, and pass the runner's request options again each time you call `thread.tool_runner()`.